Allowed IP ranges, content redaction and chat retention each come back in a different shape when you read a linked organization's effective settings through Anthropic's Compliance API. Ranges such as `10.0.0.0/8` arrive as a `string_list` under `ip_allowlist_ip_ranges`. Redaction is a `boolean` under `content_redaction_enabled`. A fixed 90-day chat retention is a nested object:

```json
{"chat": {"type": "fixed", "timescale": "day", "duration": 90}}
```

That object is the `value` of the row whose `type` is `data_retention` and whose `name` is `data_retention_periods`.